**Decision guide: which part of Adspirer Marketing Analytics fits the question?**

Adspirer Marketing Analytics is a read-only plugin for Claude made by Adspirer. It bundles several skills and one agent, and the right one depends on what is being asked.

**The question spans several ad platforms.** The match is `adspirer-analytics-cross-channel`. This skill builds blended cross-platform reports with spend, clicks, conversions, CPA (cost per acquisition), ROAS (return on ad spend) and trends by channel.

**The question is about one platform in detail.** Here `adspirer-analytics-platform-reports` applies. It covers a single ad platform in depth, at the level of campaign, ad group, ad, keyword, search term, audience or product.

**The question is why ads are not converting.** That is the job of `adspirer-analytics-attribution`, which diagnoses attribution and the conversion funnel across channels. It examines where conversions are credited, at which point the funnel drops, and why ads may not convert.

**The question concerns the plugin, not the campaigns.** Pricing, plans, usage quota, supported platforms, connections and troubleshooting belong to `adspirer-analytics-product-help`, which answers from current documentation.

**The question needs several steps.** The plugin's agent, `adspirer-analytics-agent`, is meant for multi-step read-only analysis. It uses the plugin's Analytics skills to coordinate reporting, attribution and funnel diagnosis across ad platforms and web analytics.